**A cautious rollout that fails twice at a theatre**

To avoid risk before opening night, the developer of a lighting-cue agent keeps the existing `computer_20251124` entry and adds the new desktop toolset beside it, labelled with its own `name`. The Claude API doesn't accept the request.

Two rules of the computer use tool, which gives Claude screenshots and mouse and keyboard control, are involved. First, a `computer_toolset_20260801` entry must not include `name`. The toolset version fixes the names of its member tools, such as `key` and `scroll`, and a request that includes the parameter returns an `invalid_request_error`. Second, the entry can't be declared in the same request as a `computer_20251124` entry, or as any other tool named `computer`.

The working request has the bare entry and no older computer tool next to it:

```json
{ "type": "computer_toolset_20260801" }
```